**What a "Set API_IP" message means**

A message such as `Set API_IP` or `Set PROXY_HOST`, followed by exit status 2, means a value has the wrong format in the script that tests egress from self-hosted Claude Code runners. This helper produces it:

```bash
need() { [[ ${!1} =~ $2 ]] || { echo "Set $1" >&2; exit 2; }; }
```

It covers `PROXY_HOST`, `PROXY_PORT`, `API_IP`, `DNS_IP`, `UPSTREAM`, `NODE`, `KUBE_API`, `LOCAL_SSH`, and `DIRECT_API_OPEN`. Three arrive prefilled: `PROXY_PORT` as 8443, `LOCAL_SSH` as `127.0.0.1 22`, and `DIRECT_API_OPEN` as `no`. All of them sit at the top of `egress-check.sh`, the egress check script for the self-hosted Agent Proxy (public beta).